Session management gave Claude users a view that they previously lacked, since there had been no way to see which sessions were active on an account. It lets a user see all devices and locations where the account is logged in, spot unfamiliar sessions that might indicate unauthorized access, and revoke access by terminating suspicious sessions. Termination does not log a device out of Claude Code.